The tools list of a Claude API request tells Claude which tools it can use during the conversation. When an application offers several tools, all of their schemas (the definitions that describe each tool) go into that list together. The Claude Academy course "Building with the Claude API" does this in Python inside `run_conversation`, its conversation loop, using the course's own `chat` helper function:

```python
response = chat(messages, tools=[
    get_current_datetime_schema,
    add_duration_to_datetime_schema,
    set_reminder_schema
])
```

With this call, Claude knows about all three tools of the course's reminder system.